**Handling a publish conflict between two sessions**

When another session has already published a newer version of a hosted artifact page, a publish through the TypeScript Agent SDK's `Artifact` tool fails and hands back that newer content. Claude then either merges its own changes onto the returned content or re-reads the artifact, and tries the publish again. Throwing the other session's version away is a last resort, reserved for cases where the user has explicitly requested it. The field that performs that overwrite is `force`.

```typescript
force?: boolean; // field of ArtifactInput
```

Agent SDK sessions have `Artifact` off by default, and publishing is closed to sessions authenticated with an API key.